Hook scripts need `defaultMode: 0755` when a self-hosted runner for Claude Code 2.1.339 gets its config from Kubernetes. Any step that copies or links that config into sessions should add the absent files and nothing more. Before updating, operators should also go through the `env`, hooks, rules and settings, because the release made a breaking change to how a read-only mount from a Kubernetes Secret or ConfigMap is read.